The runbook at a hotel group tells staff to abandon every open Slack conversation with Claude and start a new one after anyone changes which hosts Claude may call. The developer who inherited it wonders whether that step is needed.

It can be removed. The host rules are domain entries in a Claude Tag Bundle, changed through the Claude Tag API (beta, Claude Enterprise organizations only, beta header `experimental-claude-tag-2026-10-21`). Changes reach both existing and new Slack threads within about a minute.

This works in both directions. A newly allowed booking-status host becomes reachable in a thread that began hours earlier, and a new block entry can start refusing requests in the middle of a task. The revised runbook should say to wait about a minute before testing, and to warn people with work in progress before tightening a rule.